SEP-2149, "MCP Group Governance and Charter Template", is a companion to SEP-2148, the MCP Contributor Ladder. Both are Specification Enhancement Proposals for the Model Context Protocol (MCP). SEP-2148 defines the org-wide contributor roles that SEP-2149 refers to throughout: Member, Maintainer, Core Maintainer and Lead Maintainer. The two connect in practice, because participating in a Working Group or Interest Group is a recognized pathway to advancing on the ladder. SEP-2149 was created on 2025-01-15 and is Final, so it does not reflect changes made after finalization.